A developer who uses the Claude Platform `ant` CLI against several workspaces keeps a named profile for each, since a token from an interactive sign-in is scoped to one workspace at most. Seeing which profiles exist, reading one, and changing a setting on one are jobs for a single command group that works on profile state directly: `ant profile`. Listing is `list`, inspecting is `get`, and editing is `set`.

```bash
ant profile list
ant profile get --profile work
ant profile set workspace_id wrkspc_01... --profile work
```